Halfway through a literature review, a doctoral student in soil science wonders whether Claude can draw on recent journal papers and supply the details he needs to identify each one. He also wants to know whose journals would be searched before he relies on the results.

The Wiley Scholar Gateway Connector, listed in the Claude marketplace, answers both questions. Its listing says that it searches current literature from Wiley journals and delivers evidence-backed answers with complete source metadata, meaning the descriptive information about each source. The body of literature that the listing names is Wiley journals, so that is the coverage he can plan around.

He can add the connector with the "Add to Claude" link on its marketplace page. The listing says that responses then come with verifiable citations and DOI links to peer-reviewed sources.